Screen space is tight on a smart-oven display, so its Go backend tells Claude to keep answers short through a beta system message. After the move to Go SDK v2 and API version `2026-10-21`, the ordinary text block it passed to `NewBetaSystemMessage` is rejected as the wrong type.

System messages have their own block types in v2. `BetaSystemMessageParam.Content` is a `[]BetaSystemMessageParamContentUnion`, a union that holds `text`, `tool_addition`, and `tool_removal` blocks, and `NewBetaSystemMessage` takes blocks of that type. Wrap the text in the union's `OfText` field:

```go
// v1
block := anthropic.NewBetaTextBlock("Be brief.")

// v2
block := anthropic.BetaSystemMessageParamContentUnion{
	OfText: &anthropic.BetaTextBlockParam{Text: "Be brief."},
}
```

Outside beta, the type is simpler: `SystemMessageParam.Content` is a `[]TextBlockParam`.